The Claude Office add-in reports some `access_policies` errors and stays quiet about others. `access_policies` is its JSON list of allow/deny statements, and each statement names features through action slugs such as `file.upload`. The add-in reports an unknown action slug, and it reports a value that it cannot parse. A statement that fails the grammar, however, is dropped silently. The build-time check in the claude-for-msft-365-install plugin is the only catch for such a statement, so every warning from the build script should be fixed before shipping. Otherwise the admin ships a rule that quietly never applies.